About 10 seconds can pass between a successful Linked billing code exchange and the moment the new connection starts working. A back end that bills the customer immediately may therefore see the Claude API refuse its first request, with the code `user_profile_billing_not_authorized`. When that refusal comes during those first 10 seconds, resend the request once they are over. Linked billing is a beta feature of Claude Platform OAuth.